# Two tools for finding and connecting MCP servers

Anthropic's GitHub repository anthropics/knowledge-work-plugins contains a plugin named cowork-plugin-management, and that plugin includes a skill called cowork-plugin-customizer. One of the skill's reference files, `mcp-servers.md`, explains how to find and connect MCP servers (also called MCPs or connectors) while a plugin is being customized. It describes two tools for the job, `search_mcp_registry` and `suggest_connectors`.

The first tool handles discovery. `search_mcp_registry` searches the MCP directory for available connectors. Its input is an array of keywords:

```json
{ "keywords": ["array", "of", "search", "terms"] }
```

A search returns up to 10 results, and each result carries six fields:

- `name` is the MCP's display name.
- `description` is a one-line description.
- `tools` lists the names of the tools that the MCP provides.
- `url` is the MCP endpoint URL, the value to use in `.mcp.json`.
- `directoryUuid` is the UUID to pass to `suggest_connectors`.
- `connected` is a boolean that says whether the user has this MCP connected.

The second tool handles connection. `suggest_connectors` accepts a list of directory UUIDs:

```json
{ "directoryUuids": ["uuid1", "uuid2"] }
```

Its output is a piece of UI: it renders a Connect button for each MCP in the list, so that users can install or connect it.

The `directoryUuid` field links the two tools. A value returned by `search_mcp_registry` goes into the `directoryUuids` array that `suggest_connectors` takes.